**Which ids to send when filtering user activity**

A member who belonged to an RBAC group for even part of a UTC day is matched for that day, a rule called time-of-usage attribution. The group can be identified by a bare UUID or by its `rbac_group_...` tagged id, which appears in responses and in the spend-limits API. Users are identified as `user_...` and projects as `claude_proj_...`. These are the values for `rbac_group_id`, `user_id` and `project_id` in the `filter[]` parameter of List User Activity, a Claude API endpoint for Claude Enterprise organizations.

```http
GET /v1/organizations/analytics/users?filter[]=user_id:user_...
```